**Exact arguments to switch on server-side compaction for the tool runner, `anthropic` Python SDK?**

Pass two arguments to `client.beta.messages.tool_runner()`. The first is `betas`, containing the beta flag `compact-2026-01-12`. The second is `context_management`, whose `edits` list holds an edit of type `compact_20260112` with an `input_tokens` trigger.

```python
runner = client.beta.messages.tool_runner(
    ...,
    betas=["compact-2026-01-12"],
    context_management={"edits": [{"type": "compact_20260112", "trigger": {"type": "input_tokens", "value": 100_000}}]},
)
```

The two strings are spelled differently: the beta flag uses hyphens, and the edit type uses an underscore and an unbroken date. The trigger `value` is 100,000 input tokens in this example, and the Claude API minimum is 50,000. If your own loop rebuilds `messages`, append the full `message.content`, compaction blocks included.